**How the Pinecone RAG notebook sends its last prompt**

To produce the final reply, the Claude Cookbook's retrieval-augmented generation notebook for Pinecone (dated February 18, 2024) sends a single prompt string that starts with `\n\nHuman:` and ends with `\n\nAssistant:`. The request names claude-2.1 as the model and sets `max_tokens_to_sample` to 1024. This style of call was written for that older model. In the `anthropic` Python SDK it goes through `client.completions.create`, which the notebook wraps in a helper named `get_completion`.

```python
import anthropic

client = anthropic.Anthropic(api_key=ANTHROPIC_API_KEY)

answer = get_completion(create_answer_prompt(results_list, USER_QUESTION))
print(answer)
```